Comparing a product feed with a table of prices and a settings file involves several kinds of structured input. An agent in Claude Managed Agents, a beta feature, can work with each of them as a mounted file: the feed as `.xml` or `.json`, the table as `.csv`, and the settings as `.yaml`. Mounted means that the upload has been placed in the session's sandbox as a read-only copy. XML, JSON, CSV and YAML all belong to the supported category called data files.